**`agent.thinking` events**

`agent.thinking` is an event that a Claude Managed Agents session emits to signal progress in extended thinking. The event carries no thinking content, so the text of the agent's reasoning cannot be read from it. Extended thinking is a built-in session feature and is on by default, which means these events can show up in a session without the developer having enabled thinking.